# Proposal review: two separate questions in a long-running agent design

A proposal for a codebase-migration agent treated Claude Managed Agents and the advisor tool as rival options. The reviewers sent it back, because the two April 2026 betas answered different questions.

**Question one: what runs the agent?** Claude Managed Agents, launched in beta on April 8, 2026, was a fully managed harness for running Claude as an autonomous agent. It came with secure sandboxing, built-in tools and streaming over server-sent events. The API covered creating agents, configuring containers and running sessions. It suited a team that did not want to operate its own harness.

**Question two: which model writes the tokens?** The advisor tool followed in beta on April 9, 2026. A faster executor model did the generating, and an advisor model of higher intelligence offered strategic guidance mid-generation. For long-horizon agentic workloads, the result approached advisor-solo quality, meaning the quality of the advisor working alone, while the bulk of token generation was at executor-model rates.

**Header errors in the proposal.** The draft listed one shared beta header for everything, including a side task that produced long reports in batch. Each launch had its own value:

| Feature | Launch | Beta header |
|---|---|---|
| Claude Managed Agents (all endpoints) | April 8, 2026 | `managed-agents-2026-04-01` |
| Advisor tool | April 9, 2026 | `advisor-tool-2026-03-01` |
| 300k `max_tokens` cap, Message Batches API, Claude Opus 4.6 and Claude Sonnet 4.6 | March 30, 2026 | `output-300k-2026-03-24` |

**Requested revision.** The authors should state whether their problem is operating the harness or paying for high-intelligence tokens, then evaluate the matching feature.